Playtesters for a board-game publisher complain that the draft rulebook is too long to skim. The text is exposed as a resource, addressed by URI, on a Model Context Protocol (MCP) server, and a developer wants Claude to read it and an instruction in the same message.

In the Anthropic Python SDK, `mcp_resource_to_content` converts an MCP resource into a Claude API content block. Read the resource with your own MCP client, then place the converted block in the user message's `content` array next to a text block:

```python
from anthropic.lib.tools.mcp import mcp_resource_to_content

resource = await mcp_client.read_resource(uri="file:///path/to/doc.txt")
response = await client.beta.messages.create(
    model="claude-opus-5-6",
    max_tokens=1024,
    messages=[
        {
            "role": "user",
            "content": [
                mcp_resource_to_content(resource),
                {"type": "text", "text": "Summarize this document"},
            ],
        }
    ],
)
```

`client` is `AsyncAnthropic()`, and `mcp_client` is an initialized `ClientSession`. The `anthropic[mcp]` extra needs Python 3.10 or later. An unsupported content type or MIME type raises `UnsupportedMCPValueError`.